**Q: I assumed I'd have to pass some tracing flag to the Anthropic client in Python before it emits OpenTelemetry spans. Which flag switches it on?**

You don't need one. Once a tracer provider (the OpenTelemetry object that spans are created through) has been registered with `trace.set_tracer_provider(provider)`, a plain `Anthropic()` client emits spans for calls such as `client.messages.create(...)`. The constructor does have an `open_telemetry` argument for adjusting tracing or turning it off, but the code below gets spans without passing it.

```python
from anthropic import Anthropic
from opentelemetry import trace
from opentelemetry.sdk.trace import TracerProvider
from opentelemetry.sdk.trace.export import ConsoleSpanExporter, SimpleSpanProcessor

provider = TracerProvider()
provider.add_span_processor(SimpleSpanProcessor(ConsoleSpanExporter()))
trace.set_tracer_provider(provider)

client = Anthropic()
message = client.messages.create(
    model="claude-opus-5-6",
    max_tokens=1024,
    messages=[{"role": "user", "content": "Hello, Claude"}],
)
```